# Raising the upload limit didn't help

A water utility's screening service reports that a modest maintenance workbook is "too large" to classify. An Owner raises the upload size limit, and the same message comes back.

The message comes from a file frame, which Inference hooks (Claude Enterprise organizations only) send to an AI security server when file checks, in beta, cover an upload. With `sensitivity_labels.type` `unreadable`, Anthropic couldn't read a Microsoft Purview label for a reason that lies in the file. `too_large` means the label data, or the structure holding it, takes more than the read allows. The organization's file size limit has nothing to do with it.

The other named reasons:

- `encrypted`: encrypted or rights-protected, though not every such file gives this reason.
- `damaged`: the file is damaged.
- `legacy_binary`: an older binary Office format with no readable label. An old file with a readable label gives `found`.